**Limiting GitHub access for an agent that can push**

Because the agent's sandbox can push code, the repository needs a guard: a ruleset on the default branch that requires a pull request, so changes cannot skip review. The access token is narrow as well. It is a fine-grained token covering a single repository, granting read and write on Contents and on Pull requests, with Workflows switched off. Both conditions are prerequisites of the sentry-autofix quickstart, the Claude Managed Agents example in anthropics/claude-quickstarts that answers Sentry errors with pull requests.